**Questions and answers: names, models and one-time runs for Claude Code Desktop scheduled tasks**

**Why must each scheduled task have a unique name?**
Claude Code Desktop converts the name to lowercase kebab-case, meaning lowercase words joined by hyphens, and uses it as the task's folder name on disk. "Daily Code Review" becomes `daily-code-review`. Because the name serves as a folder name, it has to be unique across your tasks.

**Can I create a task without the dialog?**
Yes. Describe what you want in any local Desktop session. Saying "set up a daily code review that runs every morning at 9am" gives you a recurring task.

**What happens to a reminder after it runs?**
A request such as "remind me at 3pm tomorrow to check the deploy" creates a one-time task, and it disables itself once it has fired.

**What does Default · Sonnet 4.6 on the model button mean?**
It appears when **Only on this computer** is on and your account can use a model that your organization set in managed settings, here Sonnet 4.6. If you keep **Default**, Desktop starts runs with that model, although a catch-up run that starts as the app opens can use your account's runtime default instead.

**The button says Default · Set by admin. Which model is it?**
Desktop shows that label when it can't name your organization's model. On the task's detail page, click **Run now** to run the task immediately, then open the run's session. The model's name is in the row under the prompt box.